**`allowed_callers` in a custom tool definition**

`allowed_callers` lists the contexts that can call a tool. Setting it to the code execution caller makes a custom Claude API tool available to Claude's code, which is known as programmatic tool calling:

```json
{
  "name": "query_database",
  "description": "Execute a SQL query against the database",
  "input_schema": {
    // ...
  },
  "allowed_callers": ["code_execution_20260120"]
}
```

The same request must also include the `code_execution` tool in `tools`, at version `code_execution_20260120` or later. `claude-opus-5-6` supports the feature. Claude Haiku 4.5 accepts these tool versions but does not support programmatic tool calling.